**Can a Claude Console organization delete its `usage_tier` limit by API?**

*I assumed the delete call works on any limit our Claude Console org has, so my cleanup script also targets the `usage_tier` one. Fine?*

Take that one out of the script. In a Claude Console organization, the Claude API's beta Delete Spend Limit endpoint (`DELETE /v1/organizations/spend_limits/{spend_limit_id}`) deletes organization limits and workspace limits, but it does not delete the `usage_tier` limit.

One more caveat applies to the limits it does cover: deleting organization and workspace limits through the API is in an early access preview. The rules differ for Claude Enterprise organizations, where the same endpoint deletes per-user overrides and cannot remove seat-tier, group or organization-level rows.